A design lead at an e-learning company asked for the shared component library to become view-only for Claude. An engineer made the change, yet in the mobile team's Slack channel Claude can still write to the library.

The explanation lies in how Claude Tag Bundles combine. A Bundle gives Claude access to GitHub repositories wherever it is attached in Slack, and each Bundle has its own write access list (`repositories`) and read-only list (`read_only_repositories`). Moving a repository to one Bundle's read-only list doesn't guarantee that writing stops: Claude can still write to it in any channel where another Bundle grants write access.

The engineer can read the other Bundle's lists with the Claude Tag API (beta, Claude Enterprise organizations only) and look for the library in `repositories`, either by name or under an organization-wide `owner/*` entry. Ending the writes requires changing that Bundle as well.